An oversized MCP tool result isn't pasted into a Claude Code conversation. If the call succeeded, contains no images, and exceeds the MCP output token limit, Claude sees a short message with a file path in its place and can open that file whenever the content is needed. Claude Code stores these saved results under `~/.claude/projects/`, in the session's `tool-results` directory.